**`CLAUDE_CONFIG_DIR` and `cwd` for multi-tenant Claude Agent SDK hosting**

`CLAUDE_CONFIG_DIR`, set in the `env` option, should point at a directory belonging to one tenant, so that tenants in a shared container do not share the global config file `~/.claude.json`. The `cwd` option sets the session's working directory; give each tenant its own and pass it explicitly on every `query()` call. Build both paths so that no other tenant can read them.

```python
from claude_agent_sdk import ClaudeAgentOptions

tenant_dir: str = ...
config_dir: str = ...

options = ClaudeAgentOptions(
    cwd=tenant_dir,
    env={"CLAUDE_CONFIG_DIR": config_dir},
)
```